**We just pointed Office agents at our own OpenTelemetry collector, and we run through Google Vertex AI. The traces look great, but I can't see any names in them. How am I supposed to tell who did what?**

You combine the traces with your identity logs. In a direct provider deployment (Google Vertex AI, Amazon Bedrock, or a gateway), Office agents spans contain no user identity, so attribution takes three steps:

1. Filter the spans by `session.id` to isolate one continuous add-in session.
2. Read `document.url` to identify the file being worked on.
3. Correlate that session against your identity provider's logs, which can be Entra sign-in events, gateway access logs, or your bootstrap endpoint's request log.

The third step is the one that supplies the person behind the session.